# True or false: what the Claude SDKs generate for a tool

Six statements about the beta tool runner, the SDK helper that executes tools when Claude calls them.

**"Every SDK generates the input schema."** False. Go reflects on a struct with `jsonschema:` tags and Java derives the schema from an annotated class, but Anthropic's C# example spells it out by hand in the `InputSchema` of the `BetaTool` definition.

**"A Java tool needs its name passed as a string."** False. The name is the input class name in snake case, so `GetWeather` produces `get_weather` without anyone typing it.

**"Java tools use strict tool use."** True. The SDK marks each `BetaRunnableTool` with `strict: true`. The same class also drives the JSON schema and the parsing of Claude's input.

**"A Go `int` field becomes `"type": "number"`."** False. It becomes `"type": "integer"`, under the name given in its `json:` tag:

```go
type CalculateSumInput struct {
	A int `json:"a" jsonschema:"required,description=First number"`
	B int `json:"b" jsonschema:"required,description=Second number"`
}
```

This struct yields integer properties `a` and `b`.

**"Writing `required` in a Go tag changes the schema."** True. It makes the parameter mandatory and adds it to the `"required"` array, which for the struct above is `"required": ["a", "b"]`.

**"A Go field limited by `enum=` has to be mandatory."** False. The two settings are separate. This field permits two values and stays optional because its tag omits `required`:

```go
Unit string `json:"unit,omitempty" jsonschema:"enum=celsius,enum=fahrenheit,description=Temperature unit"`
```

Each allowed value takes its own `enum=` entry.